A job-listings assistant stores each user's country as a full name and each time zone as a label like "Pacific Time." Its developer wants to pass these profile values to Claude so that search results match the job seeker's area.

Both values need converting for the `user_location` parameter of Claude's web search tool, which localizes results. The `country` field takes a two-letter ISO 3166-1 alpha-2 code, such as `US`, and the API rejects an unsupported code with a 400 error. The `timezone` field takes an IANA time zone ID, such as `America/Los_Angeles`.

After mapping the profile data, the Messages API tool definition looks like this, with `type` set to the required value `approximate`:

```json
{
  "type": "web_search_20250305",
  "name": "web_search",
  "user_location": {
    "type": "approximate",
    "country": "US",
    "timezone": "America/Los_Angeles"
  }
}
```